A site reliability engineer counts requests to Claude by counting spans with one name, and she gets about double the number her application logged. She also wonders whether requests served by a backup model inflate the count.

The span is `anthropic.messages.create`, and it has two sources. The Anthropic SDK emits it with kind `CLIENT` for each Messages request, whether or not the request is streamed. The Claude API emits it with kind `SERVER` for each `POST /v1/messages` request that it authenticates. With both sources sending OpenTelemetry data, a single call can produce two spans of that name, so she should filter on span kind.

Fallback doesn't add to the count: the API emits one such span per request, even when a fallback model serves it.